The agents in Dolores's call center keep asking what their jobs will look like once software answers more of the calls. As their supervisor, she wants an industry view of how the work may be divided.

Jack Hutton, Principal Product Manager for Amazon Q in Connect, offered a forecast on Anthropic's customer support solutions page. He said: "Businesses will use generative AI, Q included, to tackle ambiguous and highly-fluid self-service use cases." Self-service here refers to cases that customers resolve without a human agent. Hutton then described the result for people: "This enables human agents to focus on complex issues that require expertise, enhancing customer satisfaction and employee development." Dolores can tell her team that, in Hutton's prediction, generative AI takes the ambiguous and shifting self-service cases while staff concentrate on complex issues where expertise is needed.